**Safety Case and Transcript storage** is the workspace setting that tells Anthropic where to send Transcripts and Safety Cases, the records your team reads, under Enterprise Frontier Safeguards (EFS, beta) on Claude Platform on AWS. The Claude Console may mark it as optional, but EFS requires a bucket there. With the setting left empty, the save might fail, or Anthropic Human Review, which EFS needs off, might be left on.